When the Microsoft Foundry deployment for a comic-book studio was created, someone called it `team-a-opus`. The studio's plot-outline agents ask for `claude-opus-5-6`, and the developer considers editing each agent to use the deployment's name.

The fix belongs in the server settings. A request to Foundry names a deployment, and a self-hosted Claude Managed Agents server sends the model ID as the deployment name. Here it would send `claude-opus-5-6`, which doesn't match. `inference.model_id_overrides` maps the Claude API ID to the deployment's actual name:

```yaml
inference:
  provider: foundry
  foundry:
    resource: my-resource
  model_id_overrides:
    claude-opus-5-6: team-a-opus
```

The agents keep naming `claude-opus-5-6`. Both sides of the mapping must refer to the same model, because the server builds each request for the model that the agent names. A deployment already named after the model ID needs no override. Restart the servers after the edit.